`mcp__ide__executeCode` is the tool on Claude Code's `ide` MCP server that runs Python code in the kernel of the active Jupyter notebook in VS Code. The `ide` server is the local connection between the Claude Code CLI and the Claude Code VS Code extension. The tool has three requirements: an active notebook, a Python kernel, and the Jupyter extension, whose identifier is `ms-toolsai.jupyter`.